**I'm looking through what the GoDaddy plugin for Claude can call. What does it offer for shopping carts, and is there anything for email?**

It covers both. For carts, the GoDaddy plugin has three tools: `create_cart`, `get_cart` and `update_cart`. The plugin's listing says that you build a cart and then pay on GoDaddy.com. For email, there are two mailbox tools, `check_mailbox_eligibility` and `create_mailbox`. The listing presents setting up new mailboxes as something for people who are already GoDaddy customers.